Lena, a platform lead at a logistics firm, has learned that her Admin API key is no use for seeing which workspaces a federation rule is enabled in. Her question now is where the right credential comes from.

The Claude API endpoint she wants, List Federation Rule Workspaces (`GET /v1/organizations/federation_rules/{federation_rule_id}/workspaces`), requires an OAuth access token with the `org:admin` scope, and there are two ways to get one. The first is to run this command:

```bash
ant auth login --scope org:admin
```

The second is to get the token from a workload identity federation rule. A token from either route meets the requirement as long as it has the `org:admin` scope, while Admin API keys are not accepted.